**Q: Our team was about to write some Claude skills from scratch, but a colleague said Anthropic has a public collection of community-made ones we should check first. Is she correct?**

She is. The Claude skills catalog is Anthropic's public catalog of community-contributed skills. Anthropic's guide to Claude for the financial industry lists it as a resource and calls it "useful for finding pre-built skills before authoring your own," which is the order of work your colleague is suggesting. Browse the catalog first, see whether a pre-built skill already does the job, and author your own if nothing fits. Keep in mind that Anthropic describes the skills in the catalog as contributed by the community.